`--exclude-dynamic-system-prompt-sections` is a command-line flag that Claude Code gained in version 2.1.98, released April 9, 2026. It was added to print mode specifically, and its stated purpose was improved cross-user prompt caching, that is, prompt caching that works better across different users. The flag is spelled as follows:

```
--exclude-dynamic-system-prompt-sections
```